Replay Theater, a Claude Code mod for reviewing the last turn's edits, is run from the `claude-code/mods` folder of a clone of anthropics/claude-code-playground. The first command below checks the plugin and the second tries it for one session. The last two add the folder as a local marketplace and install the mod from it.

```bash
claude plugin validate ./replay-theater
claude --plugin-dir ./replay-theater

claude plugin marketplace add ./
claude plugin install replay-theater@claude-code-playground-mods --scope user
```